To reach the Zoom APIs with account-wide access, a cron job or backend service first gets its token through a cache and then makes its calls. Redis holds that token cache, sitting between the service and Zoom. This is the design laid out in "Backend Automation with Server-to-Server OAuth", a use-case guide that belongs to the partner-built Zoom plugin for Claude in the GitHub repository anthropics/knowledge-work-plugins.